Listing vaults, or listing the credentials in a vault, follows two rules in Claude Managed Agents (beta). Results are paginated, so a large set arrives across several pages. The order is newest first, so the most recently created record leads the results. A vault here is the collection of third-party credentials registered for one end user. Archived records are left out by default.